arfiti-account-choice, a skill in the Arfiti plugin for Claude, picks the ledger account for a single purchase in the Arfiti finance system. The purchase is either a card charge that the bank agent posts or one line of a supplier bill. The skill decides from the records and follows a fixed order of authority, in which the client rule comes first and the vendor default comes next.